**Islands in a knowledge graph signal unmerged variants**

If a knowledge graph breaks into separate islands, that suggests name variants of one entity were left on separate nodes. A graph that forms a single connected piece shows that entity resolution succeeded in merging them. In the Claude Cookbook knowledge graph guide, the Apollo corpus resolved with `claude-sonnet-5-5` produced 21 nodes and 44 edges in one component. The Python pipeline obtains that count from the NetworkX graph `G` with `nx.number_weakly_connected_components(G)`.

```python
print(f"Graph: {G.number_of_nodes()} nodes, {G.number_of_edges()} edges")
print(f"Connected components: {nx.number_weakly_connected_components(G)}")
```